A small shop owner preparing a loan application hears that her lender is bringing in AI. She has two questions: is it running yet, and will a person still decide?

For Pacific Community Ventures (PCV), a community lender, the Claude case study answers both as of its writing. The tool is an underwriting co-pilot, in which Claude will read applications and extract the qualitative information underwriters rely on. The work was early. PCV had set aside two months for testing and targeted a rollout for late September, on the condition that all went well. That date was a target, not a completed launch.

On the second question, the co-pilot augments the underwriters' decisions. Chief Data Officer Sachi Shenoy said it does so in a way that "never replaces the human."